Every piece of drafted privacy policy text comes with a stated destination: the section of the policy where it belongs. Where no suitable section exists yet, the draft points that out and proposes creating one. Claude is given this instruction for all suggested language by the policy-monitor skill, part of the privacy-legal plugin in anthropics/claude-for-legal, which finds gaps between the policy and what a team does.